**Q: Aren't Amazon Bedrock and Claude Platform on AWS the same endpoint under two names? I have a working Bedrock curl script and want to reuse it unchanged.**

They are different endpoints. Anthropic's Claude Messages API curl examples for both sign with AWS SigV4 using an access key, secret key and session token, so that part carries over. The rest differs:

| | Amazon Bedrock | Claude Platform on AWS |
|---|---|---|
| Host | `bedrock-mantle.$AWS_REGION.api.aws` | `aws-external-anthropic.$AWS_REGION.api.aws` |
| Signing service name | `bedrock-mantle` | `aws-external-anthropic` |
| Path | `/anthropic/v1/messages` | `/v1/messages` |
| Model ID | `anthropic.claude-opus-5-5` | `claude-opus-5-5` |
| `anthropic-workspace-id` header | not sent | sent |

To port your script, change the URL, switch the flag to `--aws-sigv4 "aws:amz:$AWS_REGION:aws-external-anthropic"`, drop the `anthropic.` prefix from the model ID, and add `-H "anthropic-workspace-id: $ANTHROPIC_AWS_WORKSPACE_ID"`.